**Q: Honestly, we have no evals for our Claude integration. I assume the preserved-thinking work is blocked until we build one?**

It isn't blocked, because a safety fix never waits for an eval. On models with preserved thinking, such as Claude Fable 5.2, edits to earlier history invalidate later `thinking` blocks. The drop count, meaning how many blocks get dropped, is a measurement in its own right, and every fix that removes a history edit is safe to propose. State clearly in your migration report that no eval exists, then continue. A minimal eval is the next step only for three changes: replacing a compaction scheme, choosing to drop thinking at a boundary, and changing what Claude is told or trusts.